**Safety checks inside a `WorktreeRemove` hook**

A Claude Code `WorktreeRemove` hook, which cleans up a worktree that your `WorktreeCreate` hook made, should run two checks before it deletes the directory. First, look for uncommitted work. Claude Code detects changes with git, so when the worktree isn't in a git checkout, it doesn't see work you haven't committed. Second, look for a disk mounted inside the directory, because `rm -rf` deletes the files on a mounted disk too.